**My company is claiming our email domain for Claude Enterprise. What are my options for my personal Claude account, and what happens if I ignore it?**

You have two options during the 30-day migration window. One is to bring your existing conversations and projects into a new account inside your company's Claude organization. The other is to start fresh. If the window closes before you've picked, you get a fresh account by default, so make the choice in time if you want your conversations and projects to come along. Under either option your original personal account is deactivated, custom skills don't transfer, and connected-app authorizations are revoked. Export any skills you want to keep before migrating.